**I renamed the stack to fit our naming convention and now get `Fn::Select` errors**

While connecting an S3 bucket for Enterprise Frontier Safeguards, I changed the stack name in the CloudFormation command. The deploy stopped right away. Did it leave anything half-built?

**Answer:** No, nothing changed. When the deploy for EFS (beta) customer-owned storage stops at once with an error about `Fn::Select`, the stack's name and `RoleDigest`, the value that appears in role names like `anthropic-efs-<RoleDigest>-`, don't match each other. Go back to the **Connect storage** dialog in the Claude Console and run its command exactly as shown, stack name included. One case is different: if you were updating an existing stack that has another name, keep that stack as it is and contact your Anthropic account team.